If the `sk-ant-oat01-...` key for a self-hosted Claude Managed Agents environment leaks, fast revocation by Anthropic is not available. The response to exposure is rotation, and the operator who runs the workers is responsible for it. Day-to-day custody sits with the operator too, and the right home for the value is a secrets manager. The credential in question is the environment key, `ANTHROPIC_ENVIRONMENT_KEY`, whose scope is a single environment's work queue.